**Anthropic lists a suggested first Claude Cowork use case for each department. How were those picked?**

In the guide "Deploying Claude across your organization," each starting point by function is a Level 1 entry point, meaning a single, real deliverable that Claude produces against a team's actual files and systems. NDA review for Legal and pre-call research for Sales are two examples. The guide says these use cases were chosen because they convert quickly into Level 2 skills, where the workflow is encoded so that it is repeatable. That conversion has a condition attached: it happens once a team has run the task a few times by hand.